Least privilege for the process user is one of two controls that limit the blast radius of tool execution in a self-hosted Claude Managed Agents sandbox (beta). The other is mounting only the directories that your tools require. Both matter because tools run inside the sandbox with whatever permissions your process has. Anthropic's security boundary stops at the sandbox, so these limits are yours to set.